**When I approve a tool permanently in Claude Code, can I choose where that rule is saved? I'd like some approvals to cover my whole team.**

That depends on which interface you use. In the Claude Code extension for VS Code, the approval card offers a choice of destination file for the rule. One option is the project's shared file, `.claude/settings.json`. Be deliberate with it, because a rule saved there changes for everyone, not only for you.

The CLI gives no such choice. A rule saved from a permission prompt in the terminal always goes to your local file, `.claude/settings.local.json`, which affects only you in that project.